**Q: I planned to run everything through the Claude API's token counter: customer submissions of any length, plus my full agent request. Any catch?**

Half of the plan works as described. For user-supplied input with no size limit, the token-counting endpoint makes a good ingestion gate. Count the payload first, and if it is oversize, truncate it, summarize it, or route it to the Files API.

The catch is the agent request. The endpoint rejects requests that contain server tools, so it cannot size that one if any are included. Send the request to the model with `max_tokens: 1` and read the billed input from its usage figures. Unlike a count, this is a real model call: tiny, but paid, so get approval for the spend if you are running it on someone else's account.